The MailProbe plugin for Claude is made up of two components, as shown under "What's included" on its Claude marketplace listing. One is a connection named Mailprobe, which connects to `api.mailprobe.dev`. The other is a skill named `mailprobe`, whose description begins "Verify email addresses with the MailProbe tools."